A law librarian is asked by the firm's partners what it would mean to trust an AI tool's research output. She looks for how a legal information provider defines the standard.

Thomson Reuters gave its definition on Anthropic's Claude for legal teams page. It said the future of AI "won't be defined by where the work happens, it will be defined by whether the results can be trusted." In professional settings, according to Thomson Reuters, that means three things: AI grounded in authoritative content, validated for accuracy, and built with security at its core. The company called this the next frontier of trusted AI and said it is where Thomson Reuters is leading through its work with Anthropic.